**Q: My session died halfway through a Full Protocol run of the clinical-trial-protocol skill. Am I right that it picks up where it stopped?**

Yes. In Full Protocol mode, the clinical-trial-protocol skill in Anthropic's anthropics/healthcare GitHub repository begins by checking for a saved progress file, which it calls a waypoint: `waypoints/intervention_metadata.json`. If that file exists, the skill loads the metadata, reads the `completed_steps` array and resumes from the next incomplete step. A run that had finished Steps 0, 1 and 2, for example, would continue at Step 3. When no metadata file exists, the workflow starts from Step 0, which collects the device or drug information.